**Q: Are there house-style rules for how tasks get worded in the productivity plugin's TASKS.md?**

Yes. The task-management skill in Anthropic's productivity plugin (repository anthropics/knowledge-work-plugins) lists conventions for entries in `TASKS.md`. The task title is bolded for scannability. A task that is a commitment to someone includes "for [person]". A deadline is written as "due [date]", and an item that is waiting carries "since [date]". Additional context goes in sub-bullets. Put together, with the bracketed placeholders left in, the conventions look like this:

```markdown
- [ ] **Task title** - for [person], due [date]
  - additional context
- [ ] **Task title** - since [date]
```